**Testing an authenticated archive entry**

After adding a `headersHelper` command to a plugin's `marketplace.json` entry (Claude Code v2.1.238 or later), the way to check the entry is to install the plugin yourself. Expect a prompt first: Claude Code displays the command along with the archive URL, and the zip download waits for your acceptance. For a plugin called `my-plugin` in a marketplace called `your-marketplace`, the shell command is:

```bash
claude plugin install my-plugin@your-marketplace
```